Replay is how hand-written code recovers when a continue request on a message thread (beta, the Messages API's short-lived stored conversation) fails. It applies to three values of `error.details.error_code`: `thread_not_found`, `thread_already_continued` and `thread_continue_in_flight`. The code sends `system`, its full history and the new messages as a fresh create request. `thread_unsupported_request`, or `thread_not_found` straight after a replay, leads to dropping `thread` instead, and every other error is re-raised. In Python:

```python
reply = client.beta.messages.create(
    model="claude-opus-5-6", max_tokens=16000, cache_control={"type": "ephemeral"},
    system=SYSTEM,
    messages=history + new_messages,
    thread={"type": "create"},
    betas=["message-threads-2026-08-12"],
)
```